`metadata.google.internal` is the host that a Google Cloud workload calls, from inside the workload itself, to get the identity token it later trades for a Claude API access token through Workload Identity Federation. The request is a `GET` with one header:

```text
GET http://metadata.google.internal/computeMetadata/v1/instance/service-accounts/default/identity?audience=https://api.anthropic.com&format=full
Metadata-Flavor: Google
```

The metadata server responds on demand with a Google-signed token for the service account attached to the workload.